# The Shape of a Tool Result Message in MCP Sampling

Sampling is the Model Context Protocol (MCP) feature through which a server asks the client to obtain a completion from a language model. It is deprecated as of protocol version `2026-07-28`: new implementations SHOULD NOT adopt it, and existing ones SHOULD migrate to integrating directly with LLM provider APIs. The rules below still govern implementations that use it.

A sampling conversation has two roles, "user" and "assistant". When the model wants a tool called, that request arrives in the `CreateMessageResult` under the "assistant" role. The outcome of the call travels back in a message with the "user" role.

Since "user" serves both for ordinary prompts and for tool output, the specification restricts what a tool output message may hold. A user message with a block of `type: "tool_result"` MUST hold tool results and nothing else. Text, image and audio blocks cannot sit beside the result in the same message.

The restriction comes from the goal of working across several LLM provider APIs, among them Claude, OpenAI and Gemini. Some of these APIs give tool results a dedicated role: OpenAI has the "tool" role and Gemini has the "function" role. Keeping result messages free of other content keeps MCP sampling compatible with them.

The smallest valid case returns one result, with `content` set to a single block:

```json
{
  "role": "user",
  "content": {
    "type": "tool_result",
    "toolUseId": "call_123",
    "content": [{ "type": "text", "text": "Result data" }]
  }
}
```

The text block in this example is nested inside the result's own `content` array. It is part of the tool result, so the message contains only a tool result.